**Q: Can I treat analytics-toolkit in Atlan's Analytics Agent plugin as the place to send my requests directly?**

It isn't meant for that. Atlan's description says `analytics-toolkit` is not for a request on its own. The skill is the Analytics Toolkit, a set of shared commands for a job's state, questions, sources, metrics and chips. It comes into use when another Analytics Agent skill says to run one of those commands. Requests go to the other skills in this Claude marketplace plugin: `analytics-ask` for data questions, `analytics-build` for setting up metrics, `analytics-demo` for the demo, and `accuracy-check` or `eval-generation` for testing the agent.